**Shortlisting a home for a brewery's agent**

A craft brewery wants an agent built with Claude Managed Agents that reads fermentation logs from a remote tool server. Four platforms are on the developer's shortlist, and she needs to know which ones allow that pairing.

The feature involved is the MCP connector, which gives Claude access to tools on remote Model Context Protocol (MCP) servers. In Managed Agents it is in beta for all models on three platforms: the Claude API, Claude Platform on AWS, and Claude Models on Google Cloud (Anthropic managed). On those, the log server is declared on the agent.

Microsoft Foundry is the exception, since it lists only the Messages API for the MCP connector. If the brewery chooses Foundry, each request passes `mcp_servers` and a matching `mcp_toolset` in `tools`, with the beta header `mcp-client-2026-11-21` or `mcp-client-2025-11-20`.